`slack_channel_id` is an additional parameter of the Claude Tag List Slack Channels endpoint (GET `/v1/organizations/claude_tag/slack_channels`) in the beta Claude API. Passing it as well turns the listing into a lookup of one channel by its Slack identifiers. The response's `data` then holds that channel, or is empty when the channel is not set up. In this mode `limit` and `page` are ignored.